During a budget review, a finance analyst is asked whether the choice of underlying language model ever makes a measurable difference to an automated support agent once it is live. One published figure comes from Anthropic's case study of ASAPP, a company that applies AI to contact centers. The case study says that Claude delivered a 25-40% improvement in key business outcomes for ASAPP's GenerativeAgent, its automated customer service agent, compared to other AI models. Two conditions belong with the number when the analyst quotes it. The result was reported for production use, and it varies by use case, which is why it is a range. The case study ties the gain to ASAPP's switch to Claude in Amazon Bedrock and does not name a Claude model version.